**Choosing clever over boring**

"Choosing clever over boring" is one of the gotchas in the build-connector skill of Anthropic's Small Business plugin. The skill starts from the premise that the owner cannot debug anything. From there it concludes, in its own words, that "A clever integration that breaks in November is worse than a dull one that never does."